`max` removes every constraint on Claude's token spending apart from the output token limit. This effort level is meant for tasks that require the deepest possible reasoning and the most thorough analysis. Availability is limited: Claude 4.7 and later models support it, and the only other models that do are Claude Mythos Preview, Claude Opus 4.6 and Claude Sonnet 4.6. Effort is the Claude Platform parameter that sets how many tokens a response may draw on.